A copied setting cost a bike-rental company an afternoon. Its support widget reaches Claude through OpenAI SDK compatibility, which lets code written with the OpenAI SDK call Claude. To let the model decide when a question deserved more reasoning, an engineer borrowed a value from a colleague's Messages API service running Claude Opus 4.8:

```json
{ "type": "adaptive" }
```

The colleague's requests succeed, yet the widget's come back with a 400 error. The endpoint explains the difference. The thinking `type` value `"adaptive"` selects adaptive thinking, in which Claude determines whether and how much to think. It is valid on the Messages API for models that support it, and OpenAI SDK compatibility rejects it with a 400 error.

The engineer has two ways forward: remove `"adaptive"` from the compatibility requests, or send those requests through the Messages API, where the `thinking` field accepts it on a supporting model.